**Having Claude call its tools through JavaScript**

Someone who wants Claude to reach its tools by writing JavaScript has an experimental option in Claude Code. It is not active unless you opt in, and an organization has a way to switch it off. The name of this option is Code Mode, and it first appeared in version 2.1.323, the release of November 12, 2026.